`shs-ws-*` and `shs-mem-ws-*` are the name patterns of the per-session `/workspace` Docker volumes in the self-hosted sandbox demos of anthropics/claude-quickstarts. These volumes are never removed automatically, so over time they can fill the disk. The runbook's fix is manual: remove the ones that belong to dead sessions with `docker volume rm`.